A Claude Code mod can draw in more places than a pane, which is a sidebar beside the transcript in a wide fullscreen terminal or a framed region above the prompt otherwise. It can also draw in a band and in Claude Code's own rows, such as the spinner. In addition, a mod can call Claude Code to show something for it: a toast, a status line, or a log line without starting a turn, or a question dialog that holds a tool call until the user decides.